A program manager at a logistics firm reports to a steering committee that wants to see a plan before any construction starts. The old system will stay in service meanwhile, and she also wants its security holes found.

Two commands in the Code Modernization plugin for Claude Code cover this, with `<name>` as the system's short label:

```
modernize-brief <name> [target-stack]
modernize-harden <name>
```

The first produces the phased plan that a steering committee approves. The plugin's README states the condition directly: "Nothing is built until you approve it." The second runs a security scan of the legacy system and produces a reviewed patch. The plugin does not apply that patch. The user applies it themselves, so her team chooses whether and when the fix goes in.